The Active sessions list in Claude, under Settings > Account, can also log out the device that is in use right now:

1. Find the session marked as Current.
2. Click the three-dot menu (⋮).
3. Select "Log out."
4. Confirm the choice.

Doing this works the same as logging out from Claude's main menu.